**I've worked with the Claude API for a while, so I assume the lessons in Anthropic's tool use course are standalone and I can open whichever one I need. Is that how it's meant to be used?**

That isn't what Anthropic recommends. For its six-lesson tool use course, found in the `tool_use` folder of the anthropics/courses GitHub repository, Anthropic advises starting from the beginning with the first lesson, "Tool use overview". The reason it gives is that each lesson builds on key concepts taught in previous ones. A later lesson such as "Tool choice" or "Building a chatbot with multiple tools" therefore rests on ideas introduced earlier in the sequence.